How autonomous agents differ from code-completion tools, how Claude's capabilities influenced the development of the AI software engineer Devin, and where software engineering is heading were the topics when Anthropic sat down with two executives from Devin's maker. CEO Scott Wu and co-founder and CPO Walden Yan answered the questions. Anthropic published the exchange among its Claude Platform customer stories under the title "Building an autonomous AI engineer: A Q&A with Cognition."